"Doesn't understand fraction addition" is an inference, whereas "Adds the denominators as well as the numerators" is something a teacher can see on the page. Only the second counts as usable under Anthropic's `k12-check-for-understanding` skill, which has Claude report what a student circles, draws or writes when explaining what a response shows. These descriptions go in the teacher notes, organized by choice for multiple-choice items and by expected type of response for constructed-response items.